**We suppress certain words with `logit_bias`. The Claude call succeeded, so I assume the bias was applied?**

A successful response doesn't mean it was applied. `logit_bias` is among the fields that Claude's OpenAI SDK compatibility layer ignores, so it has no effect on what Claude writes. The same holds for `seed`, `frequency_penalty`, `presence_penalty`, `logprobs` and `top_logprobs`.

Seven more request fields are ignored too: `prediction`, `metadata`, `store`, `user`, `service_tier`, `audio` and `modalities`. Since most unsupported fields are dropped without an error, search your OpenAI SDK code for each of these names and review any logic that depends on them before you trust the results of a comparison.